The audit-support skill of Anthropic's finance plugin lists five factors that increase the sample size for a SOX control test. They are higher inherent risk in the account or process; the control being the sole control addressing a significant risk, with no redundancy; a control deficiency identified in a prior period; a new control that was not tested in prior periods; and external auditor reliance on management testing. The list accompanies the skill's table of sample sizes by control frequency and risk level.